**How to run an annotation session with the `interact` tool**

This how-to restates the instructions that the `/pdf-viewer:annotate` command gives Claude for working on an open PDF. The command belongs to the PDF Viewer plugin in Anthropic's GitHub repository anthropics/knowledge-work-plugins, and much of its work passes through a tool named `interact`.

1. **Read before suggesting anything.** Call `interact` with `get_text` on the first page range. Keep that range to no more than 20 pages. This is the workflow's Understand step.
2. **Limit the size of each proposal.** A batch of 3–5 annotations is the recommended size, because it keeps review easy for the user.
3. **Let the tool locate text.** When marking up text, choose `highlight_text` over manually supplied `rects`. It finds the coordinates automatically.
4. **Group related annotations.** Send them in one `interact` call, and make `get_screenshot` the end of each batch so the user can see what changed.
5. **Review together.** Show the user the screenshot and ask for edits.
6. **Advance and repeat.** Go on to the next section of the document and run the same cycle there.
7. **Close the session.** Remind the user that they can download the annotated PDF from the viewer toolbar.

The last three items correspond to the Review, Iterate and Finish steps of the command's default workflow.